`anthropic_beta_claude_tag_bundle_target` is the resource in Anthropic's Terraform provider that attaches a Claude Tag Bundle. Destroying one of these resources detaches the Bundle. That matters when you stop managing a Slack channel with Terraform and want the channel to stay in Claude Tag with its attachments. If the channel has such resources, replace each one with a `removed` block that sets `destroy = false`, and run `terraform apply`. The resource calls the Claude Tag API, a beta available to Claude Enterprise organizations only.